Teachers who want to watch a generic AI draft become material suited to a real classroom can see it happen with Ms. Okafor, who teaches 7th grade science. She has AI draft a differentiated informational text for readers across a wide range, then evaluates and revises it using her content expertise. Specific context, iterative feedback and pedagogical judgment make the difference. Her example appears in "Creating high quality AI outputs," a video of 10 minutes in Claude Academy's "AI Fluency for K-12 Educators" course.